Some corporate proxies route different hosts out through different public addresses. In a Claude Enterprise organization with the beta IP allowlist on, listing only the address used for `claude.ai` and `api.anthropic.com` may then be incomplete. Cowork, Claude in Chrome, Remote Tools, and the Office add-ins' work across apps feature use another host, so add the outbound address that the proxy assigns to `bridge.claudeusercontent.com` when it differs.